**Using a Cloud KMS key as a Claude API external key**

When the key to register lives in Google Cloud KMS, the beta Claude API identifies it by its full resource name. That name goes in `key_name`, next to `type: "gcp"`, inside the `provider_config` body parameter of Create External Key. The resulting provider object is called `BetaGCPExternalKeyConfig`. This request reads the resource name from a shell variable, `KEY_NAME`:

```bash
curl https://api.anthropic.com/v1/organizations/external_keys \
    -H 'Content-Type: application/json' \
    -H 'anthropic-version: 2026-10-21' \
    -H "Authorization: Bearer $ANTHROPIC_API_KEY" \
    -d "{\"provider_config\": {\"type\": \"gcp\", \"key_name\": \"$KEY_NAME\"}}"
```